**Q: The Claude Code terminal installer is offering me three ways to install a plugin. Which one keeps it to just me, and which one affects my team?**

The three options are install scopes, which decide who gets the plugin and where:

- **Install for you (user scope)** gives you the plugin in every project on this machine.
- **Install for all collaborators on this repository (project scope)** enables it for everyone who works in the repository.
- **Install for you, in this repo only (local scope)** gives it to you in the current repository and nowhere else.

User and local scope both keep the plugin to you, and project scope is the one that reaches your team. Project scope doesn't download the plugin to collaborators' machines, so each of them also runs `claude plugin install <name>@<marketplace> --scope project` once per clone.